**The Agent Battle event server isn't responding to `$EVENT_URL/api/config`. I assume something on my laptop needs fixing?**

No, nothing on your machine needs a fix. The event server is the one your Minecraft bot connects out to, and the `cwc-fix` command in anthropics/cwc-workshops treats its outage as the facilitator's problem: the facilitator restarts it from their hosting dashboard. Your part as a participant is to flag the facilitator so they know it is down. Once the server is back, your bot reconnects automatically.